A senior engineer has months of closed incident threads and a hunch that the same few problems keep returning. She wants them grouped, but she doesn't want a machine's grouping accepted without review.

Anthropic's On-Call Kit does this in Phase 1, Mine. Resolved incidents are clustered into proposed failure classes, some are reserved untouched as holdouts for Phase 3's validation, and a human reviews the proposals.

In the kit's fictional web-shop example, 60 days of history held 41 resolved incidents: 8 were reserved and 33 were mined. Clustering proposed five classes. The human merged "card declines" and "3DS failures" because they were one upstream pattern, and deleted a migration-era class that can't recur. That left `card-declines`, `webhook-lag` and `checkout-latency`. Six incidents fit none of them and were left uncategorized.